Expected spend, for a Claude API latency test, is the amount of money the timed requests are likely to cost. It is computed from token counts, which come either from the application's logs or from reading its code, combined with the Claude API pricing as currently published. Precision is not demanded at the start: a first answer marked "estimated" is acceptable when asking the user to approve the test.